An engineer named Leila is auditing what her desktop assistant and its companion server announce to each other when they connect. She wants a short list of the announced abilities that are on their way out.

In the Model Context Protocol (MCP), these announcements are capabilities, and SEP-2577 (created 2026-04-14, status Final) deprecates four of them:

- `ClientCapabilities.roots`: the client capability for listing roots
- `ClientCapabilities.sampling`: the client capability for LLM sampling
- `ClientCapabilities.tasks.requests.sampling`: the task-augmented sampling sub-capability
- `ServerCapabilities.logging`: the server capability for log messages

Three sit on the client side and one on the server side, so Leila searches both codebases. Deprecated does not mean removed: during the deprecation period, implementations that support these features SHOULD keep declaring them. The proposal is a historical record, and the current MCP specification is authoritative.